Before Claude Code v2.1.206, the `/model` picker showed Anthropic list prices in Claude Platform on AWS sessions and gateway sessions, and a row could show the price of a different model than the one it selected. In current versions, the price on a row is the price of the model that row selects, and it is a display label that doesn't affect billing.